To learn which tool produced a given output, a developer at a weather app company walks backward through the whole conversation hunting for the original call. He also wonders why a radar image returned by a tool shows up as a marker.

His code is an AI security server for Inference hooks, the allow-or-deny feature for Claude Enterprise organizations only. The backward walk is usually avoidable, because each `tool_result` block carries `tool_name`, letting a policy condition on tool identity directly. The block also has `is_error` (whether the call failed), `tool_use_id` (the `id` of the matching `tool_use` block), and `content`. That `content` is the output as text, with parts joined by newlines. Binary parts such as images become placeholder markers, and raw bytes are never sent.

```python
if block["type"] == "tool_result" and block["tool_name"] == "get_forecast":
    output = block["content"]
```

The `tool_name` value can be `null` when it isn't known.